The output log of the Claude Code VS Code extension changed what it displays in version 2.1.333 (November 30, 2026). Claude Code's debug lines from after start-up began to appear there only when the log level is Debug. At any other log level, those later debug lines are not shown in the log.